# Self-test: predict what `ant` does

Each item describes a use of `ant`, the CLI for the Claude API. The `beta:agents` commands are beta. Predict the result before reading the answer.

**1. A stdin document sets `name: Draft`, and the command also passes `--name "Researcher"`. Which name is sent?**

`Researcher` is sent. `ant` merges the document with the flags, and a flag wins any overlap. Splitting the input this way is supported:

```bash
ant beta:agents create --name "Researcher" --model '{id: claude-opus-5-6}' <<'YAML'
system: "@./prompts/researcher.txt"
YAML
```

Here the flags give the name and model, and the file supplies the system prompt.

**2. How is the literal text `@username` written in a double-quoted YAML value?**

It is written `"\\@username"`, which also holds for JSON. Single-quoted or unquoted YAML uses `\@username`. The shell's quoting doesn't decide the form, and the rule covers stdin documents and structured flag values such as `--message`.

**3. What does `AGENT_ID=$(ant beta:agents create ... --transform id --raw-output)` store?**

It stores only the new agent's ID, unquoted. `--raw-output` works like `jq -r`.

**4. What does `--transform` run against in `ant beta:agents list --format raw`?**

It runs against the pagination envelope, not the individual agents. `--format raw` prints the body's raw JSON bytes and doesn't paginate automatically.

**5. A proxy needs the key in `X-Api-Key`. Is adding `X-Api-Key: <key>` to `ANTHROPIC_CUSTOM_HEADERS` the whole fix?**

No. `ant` normally carries the key in `Authorization`, so unset `ANTHROPIC_API_KEY` and `ANTHROPIC_AUTH_TOKEN` to avoid sending that header as well. Under `--profile`, the line is ignored unless a key or token is piped to the command. The variable needs the latest `ant` version.